An interior-design assistant offers tools for searching sofas, paints and lighting. To push the most relevant one forward, its developer re-sorts the tool list before every call to the Claude API. While he is looking into slow replies with `/claude-api latency-optimize`, a read of his loop turns up that re-sorting.

This is the situation where `/claude-api preserved-thinking-migration` becomes relevant: a loop that edits, trims or reorders earlier messages, `system` or `tools` between calls. The latency workflow points to the place where `tools` gets reordered and offers the migration subcommand once. If he says yes, the migration carries on in the same session as the latency work, with no need to start over. Had the loop left messages, `system` and `tools` unchanged, the workflow would have reported that instead.